A volunteer who codes for a community theater's ticketing app wants a short script that takes last season's stage crew out of a Claude workspace. It calls `DELETE /v1/organizations/workspaces/{workspace_id}/members/{user_id}` with an API key and receives a 403 with `api_key_sensitive_actions_disabled`.

Removing a workspace member is a sensitive action, meaning an Admin API request that can change access, weaken the organization's protections, or move its data. In a Claude Console organization, no type of API key can perform one by default, so creating a different kind of key won't help. The fix is a short-lived access token with the `org:admin` scope, with `ANTHROPIC_API_KEY` unset, because the SDK and the `ant` CLI send the key when both are set.

Only an admin turning on **Allow API keys to perform sensitive actions** changes the default, and then anyone who finds a leaked key can perform those actions too.